**Q: I built an environment at claude.ai/code this morning, but it isn't in the Claude Tag environment picker for our channel. Is there a sync delay?**

Waiting won't make it appear. Environments created at `claude.ai/code` belong to your individual account, and the Claude Tag picker only lists environments scoped to the organization, so yours will never show up there. Create it as an organization-shared environment instead, from the **Cloud environments** page in admin settings at `claude.ai/admin-settings`. Then pin it on the scope whose sessions should use it. To confirm the fix, start a new thread in the channel: that thread's session should run on the pinned environment.